A bike-share operator has a month of trip records in `trips.csv` on its server and wants an agent to work out which docking stations run empty. How does the file reach the agent's container?

With Claude Managed Agents (beta) it takes two steps: upload the file with the Files API, then reference the returned ID as `file_id` in the `resources` list when creating the session. In TypeScript:

```ts
const file = await client.beta.files.upload({
  file: fs.createReadStream("trips.csv"),
});

const session = await client.beta.sessions.create({
  agent: agent.id,
  environment_id: envId,
  resources: [
    { type: "file", file_id: file.id, mount_path: "/trips.csv" }
  ],
});
```

Here `agent` and `envId` are an existing agent and environment. The file appears read-only at `/mnt/session/uploads/trips.csv`. Resources are resolved during session creation, so a bad `file_id` surfaces on the create call. Self-hosted sandboxes handle file mounting differently.